**Claude Tag support for Slack Connect channels**

Slack Connect channels are Slack channels shared with another organization, and Claude Tag gained support for them in the Claude Code 2.1.300 release of October 14, 2026. An Owner or a Claude Tag admin can let Claude in Slack answer in these channels. The option is off by default. Access bundles changed in that release too: a bundle that an admin attached to a Slack channel keeps applying once the channel becomes a Slack Connect channel, so it does not need to be removed and re-attached.